**Q: I assumed the Claude Office add-ins hold telemetry until they learn our collector address from the Claude admin console, so we get everything. Is that how it works?**

No. In a Claude Enterprise organization, traces and diagnostic logs that the Claude for M365 add-in (Excel, PowerPoint, Word, Outlook) sends before the settings arrive go to Anthropic's collector and not to your OpenTelemetry collector. They pass through the allowlist filter, which strips prompt and tool content.

The add-in makes one read of the settings and, if it fails, up to three more over the next two minutes. If all four reads fail, traces and diagnostic logs keep going to Anthropic's collector through the filter, and none reach yours, until a later read succeeds. That is usually when the add-in next loads.